A request that changes a workspace's rate-limit overrides on the Claude API has to identify two things in its URL: which workspace is affected, and which of the organization's rate-limit entries the overrides are for. The workspace's ID goes in the `workspace_id` path parameter, and the `id` of the organization's entry goes in `rate_limit_id`. Sending an `anthropic-version` header is optional. These inputs belong to Set Workspace Rate Limits, `POST /v1/organizations/workspaces/{workspace_id}/rate_limits/{rate_limit_id}`.